Field engineers at Ruben's company want to start overnight jobs on a server and pack their laptops away, but the jobs fail when credentials expire.

In a Claude Desktop SSH remote session, the Claude Code engine runs on the host. To let a turn (Claude's work until it finishes responding) complete with the device asleep or Claude Desktop closed, Ruben can give the engine a credential that outlives the turn. Other effects of a disconnect, such as stopping at a permission prompt, still apply.

This goes against the advice to prefer short-lived tokens. The engine keeps the credential on each host that `sshHostAllowlist` admits and where a user has started a session. A copy taken from the host keeps working after the engine ends, until the credential expires or Ruben revokes it at the provider or gateway.